**Q: I teach middle school and I'm trying to picture the mechanics. A student types something worrying into a MagicSchool tool. Am I right that it's checked on the spot and the teacher hears about it straight away?**

That is how MagicSchool describes its safety moderation layer. According to Keanon O'Keefe, Senior Product Manager for AI Trust, Safety, and Quality at the K-12 AI platform, a student's messages are moderated in real time as the student interacts with one of its tools. MagicSchool sends the message text via the API to its LLM Judge, which is Claude Haiku 4.5 prompted to identify indicators of self-harm or mental distress. If the judge or one of MagicSchool's other moderation tools flags the message, the teacher is alerted immediately.